A team that wants cached prompt prefixes in both direct message calls and managed agent sessions can get them on three platforms: the Claude API, Claude Platform on AWS, and Claude Models on Google Cloud (Anthropic managed). On each of these, all models are covered in either case. What differs is the release status of prompt caching: it is marked available in the Messages API, and it is in beta in Managed Agents.